Trying a different tool list for one session in Claude Managed Agents is done on the session request itself. Under the `managed-agents-2026-04-01` beta, the model, system prompt and tools (`model`, `system`, `tools`) are defined on the agent through `POST /v1/agents`, and a session is allowed to override them. The change holds for that single session and no other. The mechanism is the `agent_with_overrides` form of the session's `agent` field.